To spot oversized transcripts, a developer at a drone-surveying company searches each error message for the words "too large". It works today, but a reviewer asks what happens when the wording changes.

The reviewer has a point. Messages from the Claude Compliance API might be reworded over time. Checking `error.type` alone is not enough either, because the "transcript page too large" error uses `invalid_request_error`, the same type as the other 400 responses. The value that identifies it is the error code `transcript_page_read_limit_exceeded`, returned in `error.details.error_code`. Not every response carries a code, so this Python check tolerates its absence:

```python
def page_too_large(status: int, body: dict) -> bool:
    details = body.get("error", {}).get("details") or {}
    return (status == 400 and
            details.get("error_code") == "transcript_page_read_limit_exceeded")
```

When the check returns true for a local session transcript request, the client must not resend that same request.